Imagine Claude asks for two tools in one turn, `send_email` and `search_database`, and your TypeScript agent wants to refuse the email. On the SDK's beta tool runner, denying from the loop means answering both calls, because the functions are stopped only if each call gets a `tool_result`. Sending back nothing but the assistant turn is not enough; the tools still execute. The method for this take-over is `runner.pushMessages`, given the yielded assistant content and a user turn of results:

```typescript
runner.pushMessages({ role: "assistant", content: message.content }, { role: "user", content: toolResults })
```